**`tuf-repo-cdn.sigstore.dev` and MCP tunnel verification**

`tuf-repo-cdn.sigstore.dev` is the host to allow when cosign, the tool used to verify an MCP tunnel release for Claude Enterprise, prints `tuf refresh failed`. Permit the connection to it, or run the verification on a different machine. The rule for the artifact doesn't change in the meantime: a chart or image that fails verification must not be installed or run.